A developer maintains a recipe-planning assistant on the Claude API and has been asked to confirm that Claude's earlier reasoning survives from turn to turn. She opens the function that appends chat messages, sees that it only appends, and is ready to close the ticket.

Her review covers one part out of three. The preserved-thinking check, which verifies that a replayed `thinking` block still matches the conversation that produced it, compares the `system` prompt, the `tools` array and the `messages` array. Her audit has to cover every code path that touches any of those three between two requests of one conversation, including whatever renders the system prompt and assembles the tool list.

She should also confirm which model the assistant calls. The check applies only to models with preserved thinking, such as Claude Fable 5.1, Claude Sonnet 5.5 and Claude Haiku 5.5.